**Q: Do the Explore and Plan agents in Claude Code see my `AGENTS.md`, or is it treated differently from `CLAUDE.md`?**

They don't see it, because it is treated like any project instruction file. For an agent that omits project instructions, which means Explore, Plan or a custom agent with `omitClaudeMd`, the Claude Code engine keeps only the instruction files of kind `managed`, the organization's.

Claude Code's built-in agents-md plugin adds an `AGENTS.md` as a file of kind `project`. Everything downstream therefore handles it as a project instruction file: it gets the same place in the context, the same framing, the same omission rules and the same announcement by name.